Finishing a prototype she won't return to, Noor wants to clear out what Claude Code stored for the project, including the many screenshots and long log excerpts she pasted in.

Most of the job is one command, run in the shell:

```
claude purge
```

It deletes a project's transcripts, prompt history, and related state. It does not remove images and large text that she pasted. Those remain until the retention sweep, Claude Code's cleanup of old data, deletes them by age.

To delete the pasted material sooner, Noor removes it by hand in two places. She deletes `~/.claude/paste-cache/`, and she deletes each session's `images/` folder under Claude Code's temp directory.